A parking-garage operator's Java developer saw a colleague loop directly over a Python list call to get every Claude Managed Agents session. She wants the equivalent in Java, and the Go, C#, PHP, and Ruby teams are asking the same thing.

In these five Claude SDKs, auto-pagination goes through a named method that follows the `next_page` cursor. For the beta Sessions API, with `client` as the SDK client:

- Go: `client.Beta.Sessions.ListAutoPaging()`
- Java: `client.beta().sessions().list().autoPager()`
- C#: `(await client.Beta.Sessions.List()).Paginate()`
- PHP: `$client->beta->sessions->list()->pagingEachItem()`
- Ruby: `client.beta.sessions.list.auto_paging_each`

Each one walks through every session, so the Java service adds `autoPager()` after `list()` and needs no cursor handling. In C#, the `List()` call is awaited before `Paginate()`. All five move forward only.